**Tool inputs for risky steps with async tools**

The inputs of a risky tool, in an application that uses async tools on the Claude Messages API (slow calls answered as running and completed later), shouldn't hand a payee, address or URL directly to the action. Two designs are available. The tool can accept an ID, and the application's code finds the value in its own records. Or the tool can accept the value, and the code checks it against a list that the application keeps.

```python
# Application code (Python): look the value up by ID
payee = payees_by_id[payee_id]
```